For a meetup talk, Diego is drawing a timeline of how interactive interfaces came to the Model Context Protocol (MCP). One slide assumes that the people steering the effort began meeting only once their founding document was written, and he wants to check the order.

The body he means is the MCP Apps Working Group, which defines, evolves, and maintains the official extension for interactive user interfaces over MCP. The meetings came first. The group held its first meeting on 2025-12-17, and its initial charter, the document that sets out its mission, scope, and leadership, was dated 2026-05-21. Diego should place the meeting about five months before the charter. Between the two markers he can add 2026-01-26, when the initial stable MCP Apps extension specification was published.